# Troubleshooting Claude Developer API key creation

These entries cover problems with getting a Developer API key, the secret that lets code call the Claude API, from the Claude Console.

## The Create key button is missing or disabled

Key creation depends on your role, so the first possibility is that your role doesn't permit it. The second is that an organization admin has turned off key creation. Check which roles can create which keys, and whether an admin has disabled the feature.

## I can't choose a service account under Linked account

**Linked account** is the setting that controls who a key acts as. Picking a service account there is reserved for organization admins, which makes them the only people who can create a service account key in the Console. If you aren't an admin, ask one to create it.

## I closed the dialog and no longer have the key

The Console reveals the full key just once, at creation. Create a new key, and this time copy the value into safe storage, such as a secrets manager, before you leave the dialog.

## The key's lifetime is wrong

**Expires** controls how long a key lasts, and it can't be edited afterward. To get a different lifetime, create another key with the value that you want.

## These steps don't match my cloud platform setup

The Console procedure serves the Claude API. If you access Claude through a cloud platform, use the authentication steps that the platform provides.